An operations director is sketching how a rejected part turns into a customer report, and sometimes into a hunt for a new vendor. She wants to know where the investigation sits in each path.

Anthropic's Claude for Manufacturing plugin links skills into numbered chains, and `root-cause-capa` is step 2 in two of them. In Chain 2, inspection to CAPA (corrective and preventive action), it follows `ncr-writeup`, which hands over the nonconformance report. That chain closes on the 8D, the eight-discipline report, and its redacted customer pack. The pack is drafted and handed to a person, never sent.

In Chain 5, supplier escape to alternate source, `root-cause-capa` emits the supplier-caused flag that triggers `supplier-quote-request`. The flag is raised where the leading candidate points at purchased material, and `supplier-quote-request` blocks on any flag that is not approved.